Stderr is where `ant`, the Anthropic CLI for the Claude API, prints a note when an exported `ANTHROPIC_API_KEY` or `ANTHROPIC_AUTH_TOKEN` has overridden a login profile. For a direct answer about the credential in use, run the status command, which names the source that won:

```sh
ant auth status
```

That command reports status only, so its exit code should not be scripted against as a health check.